To confirm which `tools` and `anthropic-beta` values Anthropic's computer use demo sent, and what its `tool_use` and `tool_result` blocks contained, the place to look is the per-round-trip logs named `exchange-NN.txt`, not the chat as rendered. The rendered view is saved as well, in `chat.txt`, with its `Tool Use: <name>` lines and any error box and traceback, alongside full-page captures such as `02-chat.png` and `04-http-logs-expanded.png`. All of them are written to the output directory by `drive.py`, the Playwright script of the claude-quickstarts `verify` skill.